Two remedies remain for edited history when Claude Haiku 5.5 runs with this setting, which it allows at effort `high` or below:

```
thinking: {"type": "disabled"}
```

The client can only ever append to the conversation, or it can remove thinking blocks starting at the turn that was edited. Asking the Claude API to discard the mismatched blocks through `drop_block` is not an option in this mode. That route depends on a field that works only with `thinking: {"type": "adaptive"}` and causes a 400 alongside disabled thinking, namely `block_binding`.